To drop an image attachment in a Claude Code select dialog, step to it with Left or Right and press Backspace or Delete. Pressing Down or Escape takes you out of attachment navigation. Each of these default keys maps to a named action you can rebind: Left is `attachments:previous`, Right is `attachments:next`, removal is `attachments:remove`, and leaving is `attachments:exit`. All four live in the keybinding context named `Attachments`.